Science teachers approve each unit that a lesson-planning agent assembles. They would like to hear the plan before it starts pulling materials and get a wrap-up afterward, but the system prompt still contains "hold all findings for the final response."

With Claude Sonnet 5.5, prompt edits are enough. Begin by removing that line and any other instruction that holds updates back. Then state in the system prompt where updates should appear, for example:

```text
Before your first tool call, say in one line what you are about to do. At the end, give a short recap.
```

Claude Sonnet 5.5 follows instructions like this. Updates at set points help most in human-in-the-loop work, where a person such as the reviewing teacher follows along. Notes longer than a sentence or two come back as progress-update `thinking` blocks, so the interface should render those that have text.